**Q: My Study Description in the Synopsis has grown to a full page because I walk through every visit. Is that too much for the NIH/FDA protocol template?**

It is too long. The NIH/FDA clinical trial protocol template used by Anthropic's clinical-trial-protocol skill asks for a short description of the protocol in this field of the Synopsis (Section 1.1), "only a few sentences in length," and it should include a brief statement of the study hypothesis. Visit-level detail has its own places. The detailed schematic describing all visits belongs in Section 1.2, Schema, and the schedule of assessments belongs in Section 1.3, Schedule of Activities. Move that material to those two sections and keep the hypothesis in the description.